**The `c` shortcut during Claude Code login**

`c` is a keyboard shortcut that Claude Code 2.1.10 added to the login flow on January 17, 2026. Pressing it copied the OAuth URL. The shortcut was meant for the case in which the browser doesn't open automatically during login, leaving the user to get hold of the URL another way.